# Pull Request Thread: "Tidy Up the Skills Folder"

This pull request reorganizes a repository that is mounted on Claude Managed Agents (beta) cloud-sandbox sessions through the `github_repository` resource. At session start, the platform scans such a repository for skills, which are directories containing a `SKILL.md` that the agent reads when a task matches.

```
.claude/skills/release-notes/SKILL.md -> .claude/skills/docs/release-notes/SKILL.md
.claude/skills/db-migrate/SKILL.md    -> packages/api/.claude/skills/db-migrate/SKILL.md
.claude/skills/style/SKILL.md         -> skills/style/SKILL.md
.claude/skills/overview/SKILL.md      -> .claude/skills/SKILL.md
```

**Reviewer, on move 1:** Grouping under `docs/` adds a second directory level. Discovery goes exactly one level below the root `.claude/skills`, so `release-notes` would drop out.

**Reviewer, on move 2:** The scan doesn't discover a `.claude/skills` directory inside a package subdirectory. This skill could still surface when the agent reads files under `packages/api`, but it would no longer be found at session start.

**Reviewer, on move 3:** A `skills/` directory outside `.claude` isn't discoverable.

**Reviewer, on move 4:** A bare `SKILL.md` with no skill directory around it is missed as well. All four files need to stay at `.claude/skills/<skill-name>/SKILL.md`.

**Author:** I pushed this branch while my session was running on it, and the agent still had all four skills. Doesn't that show the layout works?

**Reviewer:** That test can't detect the problem. The scan ran once, when your session started, against the old layout, and commits pushed afterward aren't picked up. Mounting a copy of the reorganized repository on the same running session wouldn't test it either, because repositories added mid-session are not scanned. Start a new session on this branch to see what the new layout yields.

**Status:** changes requested.